**Q: I'd like to hand Zoom Video SDK frames to a worker thread. Can I simply push the pointer onto a queue in the callback?**

Pushing alone skips a step. In the Windows raw capture guide of the partner-built Zoom plugin (anthropics/knowledge-work-plugins), `onRawDataFrameReceived()` first checks `data->CanAddRef()`, then calls `data->AddRef()` so the frame survives after the callback, and only then queues it. The processing thread must call `frame->Release()` when it is done with the frame.

```cpp
void onRawDataFrameReceived(YUVRawDataI420* data) override {
    if (data->CanAddRef()) {
        data->AddRef();
        m_frameQueue.push(data);
    }
}

void ProcessingLoop() {
    while (m_running) {
        YUVRawDataI420* frame = m_frameQueue.pop();
        if (frame) {
            ProcessFrame(frame);
            frame->Release();
        }
    }
}
```